Developers who reach Claude through AWS, Google Cloud or Microsoft can have the model set its own thinking depth per request, just as they can on the Claude API. The capability is stable on the Claude API, on Amazon Bedrock and its bedrock-runtime variant, on Claude Platform on AWS, on Microsoft Foundry, and on both the Anthropic managed and Google managed forms of Claude Models on Google Cloud. Its name is adaptive thinking. It qualifies for zero data retention (ZDR), although Covered Models are subject to restrictions.